**The wait tool: cache cost and availability rule**

The wait tool is what Claude calls, with async tools on the Claude Messages API, when nothing is left to do or say until a result arrives. Adding it changes `tools`, and that invalidates the prompt cache. It also has to remain usable when you change tools mid-conversation. In any request that has a running result (`status: "running"`) or a late result (a later `tool_result` for the same call), the wait tool must be available after the last message. If it isn't, the request returns a 400 error.